**`oidc.form_action_origins` in Claude apps gateway**

`oidc.form_action_origins` is the `gateway.yaml` key where you allowlist additional origins in the sign-in redirect chain of Claude apps gateway. You need it when your identity provider redirects onward to a second host. Chrome enforces the Content Security Policy `form-action` directive against the entire redirect chain, so an unlisted host makes Chrome block the Approve button even though Safari or Firefox handle the same page. Add each additional origin to the key. To see which origin was blocked, open Chrome DevTools → Console on the Approve page.